Kwame, a doctoral student in human genetics, keeps a dozen tabs open to answer one question about a gene: one for drugs, another for variants, another for genome-wide association studies (GWAS). He would like one place where these pieces are already linked and where the gene's tie to a disease carries a score.

That place is the Open Targets Platform, which Claude reaches through the Open Targets connector. The Platform integrates publicly available datasets to build target-disease associations and to score them. It also brings in annotation information about:

- targets
- diseases/phenotypes
- drugs
- variants
- GWAS and molecular QTL studies
- credible sets

The most relevant relationships among these are integrated as well. After connecting Open Targets in Claude under Settings > Connectors, Kwame can ask about his gene in a conversation and draw on this combined data.